# Support thread: "my agent can see the links but won't open them"

**Developer:** My Claude Managed Agents agent uses `read` to open a file of vendor URLs, then calls `web_fetch` on each one. Every call returns `url_not_in_prior_context`.

**Support:** That error result means the URL has not appeared in the session in a place that counts. Since October 7, 2026, `web_fetch` has fetched only URLs seen earlier in places such as user message text, a `web_search` result, or a page it already fetched. Output from `read` does not qualify, and neither does output from `bash` or an MCP tool.

**Developer:** Could I attach the list as a document, or paste it into the system prompt?

**Support:** Neither counts, and a URL that appears only in Claude's own output does not count either. The restriction reduces the risk of data exfiltration. Send the URLs in the text of a `user.message` event.

**Developer:** What about letting the agent find the pages through search?

**Support:** A search result qualifies, but check your networking. In a cloud environment with `limited` networking, `web_search` has omitted results from hosts that `allowed_hosts` does not match since the same date. With no hosts listed, neither tool returns a page or a search result, and `allow_package_managers` and `allow_mcp_servers` add no hosts for these tools.

**Developer:** Can I trace these sessions in our observability platform?

**Support:** OpenTelemetry export launched in beta on October 14, 2026 and covers Managed Agents sessions and Messages API requests. The Claude SDK emits spans, and adding an OpenTelemetry destination in the Claude Console gets you spans from the API.